The same export script works on a laptop and fails on the build server at a karaoke-app studio. Nobody has disabled anything, and the credential is a day old.

The Claude Platform Compliance API returns a 401 `authentication_error` with this message:

```text
API key is invalid.
```

It means the value sent doesn't match any usable key, for example because it was truncated or altered when it was stored. Deactivated and expired keys get different messages. The developer compares the value that the build server puts in `x-api-key` with the secret saved when the key was created. If the saved secret is intact and only the server's copy differs, correcting that copy and resending is enough. If the saved secret is wrong too, a new key is required, because the full secret is shown only once. Retrying the unchanged request won't help.